Registering your own tool implementation is something the `ant` CLI worker has no way to do. A team that runs a self-hosted sandbox in Claude Managed Agents (beta) and wants a prebuilt worker to answer custom tool calls, which are calls to tools written in the team's code, therefore needs the other option: the SDK worker. Under the sandbox-per-session pattern, that worker belongs inside the sandbox itself.